The `error` field of a deployment run explains why a Managed Agents deployment failed to create a session. In responses from the Claude API's beta `GET /v1/deployment_runs` endpoint, it is an object with a `type`, such as `"environment_archived_error"` for an archived environment, and a `message`. It is null on success. For a real run, exactly one of `error` or `session_id` is non-null. Anthropic's sample response fills in both with placeholder values, which a real run never does.

```json
"error": {
  "message": "message",
  "type": "environment_archived_error"
}
```